Differentiating a single lesson may not be enough for a below-level student whose inferred gap exceeds one within-band conceptual step. In that case the teacher's plan should say that Tier 2/3 support may be needed beyond lesson-level differentiation. Rule R8 in `references/science.md`, loaded by the `k12-lesson-differentiation` skill in anthropics/k12-teacher-skills, instructs Claude to place this flag in the plan's Next Steps block.